"Write simply" has not changed the fundraising updates that a wildlife charity drafts with Claude Fable 5.1, whose prose is sometimes denser than Claude Fable 5's. The developer wants wording that spells out what to avoid.

An instruction that defines the anti-pattern, mannered prose, helps. It pairs literal phrases with showy ones and gives the reasons against the showy ones. It goes in a user message (preferred) or the system prompt:

```text
Mannered prose substitutes metaphor and flourish for direct statement. Instead of "a parameter worth varying," the mannered writer produces "a dial worth turning." Instead of "this point still matters," they write "this point earns its keep." The phrases exist to display the writer, not to convey the idea, and readers can tell. That is why mannered prose irritates: it makes the reader work harder so the writer can perform. It is also imprecise. Metaphors drag in connotations the writer did not choose and cannot control. The fix is to say what you mean. When a literal phrase is available, use it.
```

Its closing demand is concrete: use the literal phrase when one exists.